**Archive, then create: the replacement procedure**

The archive operation on a Claude Managed Agents (beta) vault credential has two effects: it purges the stored secret, and it frees the credential's key for a replacement. It is the first step whenever `mcp_server_url`, `secret_name`, `token_endpoint` or `client_id` must change, since those four fields are immutable. The second step is creating a new credential with the values you want. Because the old secret is purged and vault secrets are write-only, the new credential needs its secret supplied again.